**An `unknown option` error when opening agent view**

A documented flag that fails with `unknown option` can mean the installed Claude Code version predates that flag. This is how `claude agents`, the command that opens agent view, responds to flags it doesn't yet support. Flags are only one case. Agent view, where Claude Code lists your background sessions and their state, has evolved quickly during its research preview, and other behavior on older versions can also differ from current descriptions. Flags and behaviors arrived in specific versions, so compare against the version you run.